`tunnel-connect` and `tunnel-setup` are the token Secrets in a Helm install of a Claude Enterprise MCP tunnel: the first holds the connect token and the second holds the setup token. Three more Secrets hold certificate material. `mcp-tunnel` contains the certificate authority (CA) and server certificate that setup stores, `tunnel-ca` contains your own CA, and `tunnel-tls` contains your own server certificate. A name changes when you replace a connect token or your own CA.